`CLAUDE_CODE_ATTRIBUTION_PROJECT` names the claude.ai Project that Claude Code usage is reported under. Its value is the Project's UUID or ID, it is set in the launch environment, and it requires Claude Code v2.1.305 or later. The variable takes precedence over the `/project` command, the `attributionProject` setting and the organization's default. Claude Code sends it under the same conditions as the `attributionProject` setting. Replace the placeholder with the real identifier:

```bash
export CLAUDE_CODE_ATTRIBUTION_PROJECT="<project UUID or ID>"
claude
```